# Troubleshooting: Claude Code ignores telemetry variables in project settings

**Symptom.** A developer adds OpenTelemetry variables under the `env` key of a project's Claude Code settings. Nothing reaches the collector, or prompts stay redacted, or `host.name` never shows up.

**Cause.** Claude Code accepts certain telemetry variables only from the shell, user settings, or managed settings. `CLAUDE_CODE_ENABLE_TELEMETRY` is one of them, along with every OpenTelemetry variable that turns on export, chooses its destination, or captures content. In project and local settings these are ignored, apart from off values.

**Check each symptom.**

- *No data arrives.* The names are probably fine: Claude Code supports the standard `OTEL_METRICS_EXPORTER`, `OTEL_LOGS_EXPORTER`, `OTEL_EXPORTER_OTLP_ENDPOINT`, `OTEL_EXPORTER_OTLP_PROTOCOL`, `OTEL_EXPORTER_OTLP_HEADERS`, `OTEL_METRIC_EXPORT_INTERVAL`, and `OTEL_RESOURCE_ATTRIBUTES`, plus signal-specific variants. Look at where the export and destination variables are set.
- *Prompts are redacted.* Redaction is the default for user prompt text in traces and logs. `OTEL_LOG_USER_PROMPTS=1` includes the text, but a project or local file can only supply an off value for it.
- *No machine identity.* `OTEL_RESOURCE_INCLUDE_HOST=1` adds the machine's name and ID as the resource attributes `host.name` and `host.id`. It is excluded by default, ignored in project and local settings, and requires Claude Code v2.1.326 or later.

**Fix.** Move the variables to user settings in `~/.claude/settings.json`, then relaunch `claude`, because OpenTelemetry monitoring keeps the values it read at startup:

```json
{
  "env": {
    "OTEL_LOG_USER_PROMPTS": "1",
    "OTEL_RESOURCE_INCLUDE_HOST": "1"
  }
}
```

**What can stay.** `OTEL_RESOURCE_ATTRIBUTES` and the export interval, timeout, and compression variables, `OTEL_METRIC_EXPORT_INTERVAL` among them, do apply from project and local settings.